# A Claude Code change that lasts for one session only

A change you make in Claude Code can end up applying to the current session alone, because a file could not be updated. Plan to repeat the change at a later time. Claude Code names the file concerned and spells out the limit in a configuration warning: `Make this change again later: <path> could not be updated, so it applies to this session only`. The `<path>` placeholder is filled with the location that Claude Code failed to update.